**Checklist: end-of-turn tests for a streaming Claude tool runner, by SDK version**

Use this list when an agent built on `client.beta.messages.toolRunner` with `stream: true` must behave correctly across releases of `@anthropic-ai/sdk`, the Claude TypeScript SDK. The runner is in the beta namespace and yields one stream per turn. Each test reads `stop_reason`, the reason the turn ended, which travels in the stream's `message_delta` event along with usage and is available on the message that `finalMessage()` returns.

```typescript
for await (const messageStream of runner) {
  const message = await messageStream.finalMessage();
  const hasToolUse = message.content.some((b) => b.type === "tool_use");
  if (message.stop_reason === "refusal") break;
  if (hasToolUse && message.stop_reason === "end_turn") break;
  if (hasToolUse && message.stop_reason !== "tool_use" && message.stop_reason !== "pause_turn") {
    throw new Error(`tool input cut off by ${message.stop_reason}`);
  }
  if ((message.stop_reason as string) === "schema_enforcement_failed") {
    throw new Error("output never matched the schema");
  }
}
```

1. **Does a turn with a tool call continue only on `tool_use` or `pause_turn`?** Any other value should end the loop. Schema validation does not replace this test, since a truncated input can pass it.
2. **Is the installed release older than 0.121.0?** Those releases run the tools of such a turn anyway, so the check above is what prevents execution.
3. **Do `refusal` and `schema_enforcement_failed` halt the loop?** Both should, whether or not the turn contains a tool call.
4. **Is a cut-off text answer left alone?** When `max_tokens` truncates a plain text reply with no tool call, the runner simply returns it as the final message.
5. **Is `pause_turn` allowed through?** Starting with 0.121.0, the runner resumes a paused turn without help from application code.